How can raw search results be kept from filling the context window in a Claude API application? On Claude 4.6 and later models, with Fable and Mythos among them, Claude can write and run filtering code over the results first, and only then do they reach the context. Accuracy improves, and tokens are used more efficiently. This behavior belongs to the server-side web search and web fetch tools in versions dated `_20260209` or later, and it is called dynamic filtering.